**Why an authorization server shows up as a gateway marked Skipped**

A gateway entry with its connection check marked **Skipped** appears when an authorization server is registered in Claude Tag, because the identity token's audience is recorded as a gateway and the console's probe doesn't run for token endpoints. Getting that far requires confirming that the server verifies each token's owner; one that omits this subject check must never be connected. The confirmation is the checkbox **This authorization server checks that each token's subject belongs to your organization**, and selecting it is what enables **Register server**.